**Logging strings or objects in MCP**

A plain string and a structured object are both valid log content in the Model Context Protocol (MCP), because the schema accepts any value that can be serialized as JSON. This applies to the server-to-client `notifications/message` notification, deprecated as of protocol version 2026-07-28. The schema types the payload as `unknown` and requires it to be present. The params field that holds the payload is `data`, shown here with a string.

```json
{
  "level": "error",
  "data": "Connection failed"
}
```